A food bank's coordinator types requests into a web form, for example "Draft a rota script for Saturday's volunteers." The developer holds that sentence in a string and needs to hand it to an assistant that is already running.

In Claude Managed Agents (beta), the running agent instance is a session, and your application talks to it through events. The Python SDK call is `client.beta.sessions.events.send`. It takes the session ID and an `events` list. The coordinator's sentence becomes a user turn in that list: an object with `"type": "user.message"` and a `content` array of blocks, here one text block.

```python
request = "Draft a rota script for Saturday's volunteers"

client.beta.sessions.events.send(
    session.id,
    events=[
        {
            "type": "user.message",
            "content": [
                {"type": "text", "text": request},
            ],
        },
    ],
)
```

`client` is an `Anthropic()` client. In the quickstart pattern, this call comes after the event stream has been opened with `client.beta.sessions.events.stream(session.id)`.